Continuous memory across Claude Code sessions can be added through a plugin that turns conversations into tiered daily logs, in which recent entries and older entries are kept at different levels. Three operations produce the logs: conversations are extracted, summarized and compressed. The plugin that does this is called Remember, and it is listed among the plugins on the Claude marketplace.